**Typing the success case for a compaction call**

*I'm defining response types for our Claude API client. When on-demand compaction works, should I model `content` as a list that mixes thinking, text and the summary?*

Model it more narrowly. With on-demand compaction (beta `compact-2026-09-04`, requested through `"compaction": {"type": "summarize"}`), a successful response contains exactly one content block, a signed `compaction` block. No text, thinking or tool call sits next to it. The response also reports `stop_reason: "compaction"`, so your success type can require both conditions: that stop reason and that single block. Give the failure case its own type, because an attempt that writes no summary still returns HTTP 200, with empty `content` and a different `stop_reason`.